**Worked Example: One Intake, Two Deadlines**

Suppose a student runs `/legal-clinic:client-intake`, from Anthropic's claude-for-legal legal-clinic plugin, with a hypothetical housing client. The client was served a complaint and also holds a summons with a printed hearing date. Step 7 of the skill makes a copy-ready `/legal-clinic:deadlines --add` block a required deliverable for any deadline the intake reveals, such as an answer due or an eviction court date, so that the student need not re-transcribe it.

Two deadlines produce two blocks. The skill forbids combining them, since each one routes through the deadlines skill's pre-add duplicate check. The response deadline must be counted from service, so its date stays unfilled (the citation is the skill's own sample):

```
/legal-clinic:deadlines --add
  case=[case slug or client-last-name-keyword]
  type=response
  description="[one-line description of what is due]"
  due=[VERIFY — student + supervisor compute from triggering event]
  source="UD complaint served 2026-05-04, CCP § 1167"
  owner=[student name]
  warnings=[14,7,3,1]
```

The second block has the same seven fields (`case`, `type`, `description`, `due`, `source`, `owner` and `warnings`) but uses `type=hearing`, and its `due=` holds the date printed on the summons, because the triggering document states it. For the first block, the deadlines skill computes nothing; the student and supervisor work out the date and update the entry.

Before analysis begins, the summary's verification prompts ask the student to confirm the facts relied on with the client or documents, to take deadline dates from the actual notice or court document rather than the client's memory, and to treat any legal conclusion as a starting hypothesis needing research. Had the client described no deadline at all, the summary would leave out Deadlines to log instead of fabricating an entry.